**Our admin controls plugins and hasn't made the Design plugin available. I assume that blocks us from running a design system drift review in Claude Cowork?**

It doesn't. The Design plugin is optional for this review, which checks shipped screens and open pull requests for departures from your design system. If your admin manages plugins and Design isn't available yet, skip that step, because the review prompt works without it:

```
Review the shipped screens and open PRs in this folder against our design system. For each one, list every place it drifts from our tokens, components, spacing, or interaction patterns, rate the severity, and suggest the system-compliant fix. Skip anything that already matches.
```

What the plugin adds is the `/design-system` command, already structured to audit components for naming, token use and hardcoded values.